**I'm writing the Python agent definition for the GitHub MCP server in Claude Managed Agents and can't find the field for my PAT. Where does it go in `mcp_servers`?**

It doesn't go there. In Claude Managed Agents (beta), the agent definition carries the GitHub MCP server's URL and no authentication token. You declare the server in `mcp_servers`, then add an `mcp_toolset` entry to `tools` whose `mcp_server_name` matches the server's `name`:

```python
agent = client.beta.agents.create(
    name="PR Helper",
    model="claude-opus-5-6",
    system="You review code and propose fixes on GitHub.",
    mcp_servers=[
        {
            "type": "url",
            "name": "github",
            "url": "https://api.githubcopilot.com/mcp/",
        },
    ],
    tools=[
        {"type": "mcp_toolset", "mcp_server_name": "github"},
    ],
)
```

The server entry has three keys: `type` set to `"url"`, a `name`, and the `url` `https://api.githubcopilot.com/mcp/`. Other toolsets, such as `agent_toolset_20260401`, can be listed in the same `tools` array.